On Monday, a marketing agency backed up its agent server. On Wednesday, it deleted a credential and blocked a campaign agent from the ad-buying tool. A rollback on Friday restores Monday's backup, which predates both decisions.

For self-hosted Claude Managed Agents rolling back to a release with workload authorization grants (beta, giving each agent an OAuth access token for protected MCP servers), that work must be redone after a restore. Repeat every deletion made since the backup, and stop again any agent whose access had been stopped.

Stopping access takes four steps. Remove the MCP server's entries and toolsets from the agent and from each subagent that any of its versions lists. Have the authorization server refuse them and revoke their tokens. Restart the servers. Finally, revoke any other vault credential for that MCP server where it was issued.